**Seeing which Slack workspaces are set up for Claude Tag**

An organization that wants an inventory of its own Slack workspaces that have been set up for Claude Tag can get one from the beta Claude API. The most recently set-up workspace comes first, because results are sorted newest first on `created_at`. The call is a GET request to `/v1/organizations/claude_tag/slack_workspaces`, known as List Slack Workspaces, and it can carry the optional `anthropic-version` and `anthropic-beta` headers.

```bash
curl https://api.anthropic.com/v1/organizations/claude_tag/slack_workspaces \
    -H "Authorization: Bearer $ANTHROPIC_API_KEY" \
    -H 'anthropic-beta: experimental-claude-tag-2026-10-21' \
    -H 'anthropic-version: 2026-10-21'
```